Each iteration of the Claude SDK tool runner (beta), the helper that automates the tool-calling loop, yields the assistant message before any requested tool executes, and it lets your code intervene. This covers several control needs with no manual loop: error interception (inspecting a tool result before Claude gets it), result modification (mutating that result), and per-turn retries or parameter changes. Human-in-the-loop approval is the exception, and the manual agentic loop is recommended for it.